In the C# SDK for the Claude API, `SetParams()` and `PushMessages()` are the tool runner methods that take over message history. The tool runner is a beta helper that runs the agentic loop: it sends requests, executes the tools Claude calls and appends the results. Calling either method inside the loop flags the runner's state as modified. For that turn, the runner skips its automatic append and does not execute the tool calls. Your code then has to push the assistant message and a tool result, or the conversation makes no forward progress.